**Testing with your own stream in Zoom raw video capture**

The Zoom plugin's raw video capture guide, written for the Zoom Windows Meeting SDK, attaches a short test to its "No Frames Received" checklist. When a subscription delivers no raw video frames, the developer should subscribe to their own video stream first. The reason that the guide gives is that one's own stream is easier to control.